`current_context_window_tokens` is the attribute in which the Claude Cookbook's traditional compaction example (Python, recipe "Session memory compaction", model `claude-sonnet-4-6`) keeps its approximation of the conversation's size. After each response it is set to input tokens plus cache-read input tokens plus output tokens, all taken from `response.usage`. The example also reports that the prompt cache was used whenever `cache_read > 0`.

```python
cache_read = getattr(response.usage, "cache_read_input_tokens", 0) or 0
total_input = response.usage.input_tokens + cache_read
self.current_context_window_tokens = total_input + response.usage.output_tokens
```